**An employee left a shared office computer logged in to claude.ai. Can a script log them out without costing them their membership?**

On Claude Enterprise, yes. On November 5, 2026, the Admin API gained a beta capability to sign a member of a Claude Enterprise (claude.ai) organization out of Claude everywhere. The member stayed in the organization and could sign in again, which suits your case.

Two cautions apply. Because signing back in remained possible, the request is no substitute for removing someone whose access should end. There were also some things the request didn't end, despite the word "everywhere." The "Sign a member out everywhere" guide covers those exceptions along with the beta header you need to send.